Adding one more line to the action list seemed like enough. The developer of a board-game rules helper uses an API key on Claude Platform on AWS, and placed the key permission inside the same statement that is scoped to the app's workspace. Authentication with the key still is not permitted.

The permission in question is `aws-external-anthropic:CallWithBearerToken`, the IAM action that a principal needs to authenticate with an API key. It is route-less, meaning it maps to no API route, and it does not bind to a workspace ARN. A workspace-scoped statement therefore cannot grant it. It goes in a statement of its own with `Resource: "*"`:

```json
{
  "Effect": "Allow",
  "Action": "aws-external-anthropic:CallWithBearerToken",
  "Resource": "*"
}
```

The other actions stay in the workspace-scoped statement. A principal that authenticates with AWS SigV4 only does not need this action.